**Why the estimator is usually the bottleneck**

In make-to-order work, each job has to be priced from a fresh start: a cost is built up first, and commercial judgment is applied afterwards. That makes quoting slow and dependent on expertise, and it usually leaves the estimator as the bottleneck. This account of the problem is the one given at the opening of the `quote-build` skill, part of the Claude for Manufacturing plugin.